**Directory resources in the MCP Skills Extension**

SEP-2640, the Skills Extension for the Model Context Protocol (MCP), was created on 2026-04-23 and has Final status. It serves Agent Skills over MCP by exposing each file of a skill as a resource. A skill is a directory that holds at least a `SKILL.md` file of workflow instructions, and those instructions often point at a folder: pick a template from `templates/`, or run the matching script in `scripts/`. The agent has to find out what the folder holds before it can act.

The existing `resources/list` method is the wrong tool for that question. It enumerates a server's whole resource space, not one subtree, and servers whose catalogs are large, generated or unenumerable may offer no meaningful global listing. The extension therefore adds an optional method, `resources/directory/read`.

The method operates on directory resources, which are resources whose `mimeType` is `inode/directory`. When a skill namespace is served as individual files, each directory level qualifies. That covers the skill root, `skill://pdf-processing`, and every subdirectory, such as `skill://pdf-processing/templates`. These URIs carry no trailing slash. A directory resource does not have to appear in `resources/list`, and it can be addressed whether it is listed or not.

Support is opt-in. A server turns it on with the boolean `directoryRead` setting, which defaults to `false`:

```json
{
  "capabilities": {
    "extensions": {
      "io.modelcontextprotocol/skills": {
        "directoryRead": true
      }
    }
  }
}
```

Clients MUST NOT call `resources/directory/read` on a server that has not declared `directoryRead: true`. The SEP is a historical record of the design as accepted, so the current MCP specification is the authority for later protocol changes.